**I'm new to this and have never written a Claude skill. Can I really just describe what I want and get help building it?**

Yes. A skill teaches Claude a repeatable workflow tailored to how you work, and one way to create it is to describe what you want and have Claude help build it. You can also write the instructions directly yourself. For complex workflows, there are two further routes: uploading skill folders or using the skill-creator. Anthropic laid out these options on December 18, 2025, when it said that creating skills had become simpler.